A retailer building a product-description generator on Claude has connected four of its own buckets, and a new operations hire sees a different label beside each in the Claude Console. She wants to know which ones need work today.

The labels are bucket statuses for customer-owned storage under Enterprise Frontier Safeguards (EFS, in beta), and they apply to Amazon S3 and Google Cloud Storage alike:

| Status | What it tells her |
| --- | --- |
| **Needs setup** | **Test setup** has not passed yet. |
| **Ready** | **Test setup** passed, but no workspace uses the bucket. |
| **Active** | A workspace is set to use the bucket. |
| **Failed last check** | The latest check did not pass. |

The bucket marked **Failed last check** has a problem to fix, and the one marked **Needs setup** still has to get through **Test setup**. **Ready** is not an error. It describes a tested bucket that no workspace uses.